When two bike-rental companies merged, the developer maintaining their route-suggestion feature refreshed a linked cloud account in the Verification Portal and read: “The Claude Platform organization on this account is already managed under another Verification Portal profile”.

This message appears after **Refresh** when the Claude Platform organization doesn't get linked, and it has two remedies. One is to sign in as an admin of the organization that the message refers to, which suits her if she is one of its admins. The other is to contact Anthropic support at https://support.claude.com/en/articles/9015913-how-to-get-support, which is the route left if she isn't.

Should she write to support, the request includes her organization's name, the cloud account's ID, and the message exactly as the portal displayed it.